**Workspace membership needed for federation token exchange**

Creating an issuer and a rule may not finish a workload identity federation setup on Claude Platform. For token exchange, the rule's target service account must also belong to the rule's workspace. Service accounts are already in the Default Workspace, so nothing more is needed there. Any other workspace calls for one more Claude Admin API request, made with an `org:admin` OAuth token. In the Python SDK (releases since August 26, 2026), for service account `sa`, it is `service_accounts.workspaces.add`:

```python
client.beta.organization.service_accounts.workspaces.add(
    sa.id,
    workspace_id="wrkspc_...",
    workspace_role="workspace_developer",
)
```